**I'm new to this. Once I have the Supabase plugin in Claude Code, what do I do first, and what do I type?**

Connect your Supabase account first. After that, you interact with your projects by writing prompts in plain language. The plugin's listing in the Claude plugin marketplace suggests five to try. "List all my Supabase projects" is the shortest of them. For data, there is "Run a SQL query to get all users created this month". Code and debugging are covered by "Generate TypeScript types for my database schema" and "Show me the logs for my Edge Functions". The last one changes a table: "Create a new migration to add an email column to the users table".